A hotel-booking assistant written in Java builds its Claude client with `AnthropicOkHttpClient.fromEnv()`. A teammate edits an environment variable to change how much content the traces hold, yet the new value has no effect. The service's launch script turns out to set a Java system property for the same tracing setting.

The Anthropic Java SDK gives system properties priority over the environment for OpenTelemetry tracing. Three properties take precedence over the environment variables:

- `anthropic.openTelemetry`
- `anthropic.openTelemetryTracesContentMode`
- `anthropic.openTelemetryTracesMaxContentBytes`

In this case the launch script sets `anthropic.openTelemetryTracesMaxContentBytes`, so its value wins and the environment edit is overridden. The team can either remove the property from the script so that the environment variable applies, or change the value in the script. The same precedence lets a developer override an inherited environment for one JVM launch by setting the property there.